When `allow_package_managers` is `true`, a Claude Managed Agents (beta) sandbox on `limited` networking gains these registry hosts, from a list that Anthropic maintains and can change:

| Ecosystem | Hosts |
| --- | --- |
| Node.js | `registry.npmjs.org`, `registry.yarnpkg.com`, `nodejs.org` |
| Python | `pypi.org`, `files.pythonhosted.org` |
| Rust | `crates.io`, `index.crates.io`, `static.crates.io`, `static.rust-lang.org` |
| Go | `proxy.golang.org`, `sum.golang.org` |
| Java | `repo1.maven.org`, `repo.maven.apache.org`, `services.gradle.org`, `plugins.gradle.org`, `plugins-artifacts.gradle.org` |
| Ruby | `rubygems.org`, `index.rubygems.org` |
| PHP | `packagist.org`, `repo.packagist.org` |
| Ubuntu (apt) | `archive.ubuntu.com`, `security.ubuntu.com`, `ppa.launchpad.net` |

They are reachable in addition to the entries in `allowed_hosts`. The same flag also opens code hosting and container hosts.